A venture analyst is drafting a memo on startups that changed direction and wants a revenue figure for an AI search company that rebuilt itself around an agent. He finds two different numbers for the same company and has to decide how to cite them.

The company is Genspark, an AI workspace for knowledge workers, and both numbers appear in Anthropic's customer story about it. The summary says that Genspark surpassed $250 million in annual recurring revenue after pivoting in early 2025 to the Super Agent, its Claude-driven system for coordinating tools. The outcome part, headed "From experiment to $250M ARR," says that the Super Agent helped Genspark grow past $200 million in annualized revenue.

The analyst can report both with their own wording, $250 million as annual recurring revenue and $200 million as annualized revenue, and attribute each to Anthropic's story.